Personal Finance in Claude has its own hub, and Anthropic says conversations held with Claude in that Personal Finance hub aren't used to train its models. The statement is specific to chats in the hub. For anything a user shares with Claude outside the hub, the user's privacy settings apply.